After telling the memory rebuild for a chess-coaching app to focus on students' opening repertoires, its developer wants to see which notes it opens and what it writes, without waiting hours for the result.

A dream in Claude Managed Agents (research preview on the Claude API) is the job that reorganizes a memory store using past sessions, and its pipeline runs in a session of its own. Once the dream's status is `running`, the `session_id` field points at that session. The field is `sessionId` in Java, `sessionID` in PHP, and `SessionID` in C# and Go. Stream that session's events to observe reads and writes in real time.

Missing the live run doesn't lose the record. When the dream reaches a terminal state (`completed`, `failed` or `canceled`), the session is archived and not deleted, so the transcript can still be read.